**On-call runbook: dashboard changes after `fallbacks` goes live**

Our support bot now uses server-side fallback, a Claude Messages API beta that reruns a classifier-declined request on another model inside one call. Each run on a model is an *attempt*, and `usage.iterations` lists the attempts with their model and token counts. Check these explanations before escalating.

**Signal: spend appears under a model that the bot never requests.**
This is expected. Billing follows the attempt, so each one is charged at the prices of the model that ran it. Break costs down by the `model` value in each `usage.iterations` entry, and don't price a whole request at the requested model's rates.

**Signal: some requests are slower to start.**
Time to first byte is the wait before the first piece of the response arrives. When the first model refuses before producing any output, that wait includes the declined attempt. Chart requests that have a `fallback_message` entry separately from the rest.

**Signal: refusals reach users during traffic peaks.**
Look at the fallback model's rate limits. An attempt counts against the limits of its own model, and a fallback model with no room means that the caller receives the refusal. Size those limits for the refusal volume that we expect.

**Signal: a listed fallback model was passed over.**
Find out whether the request ran on a message thread, where the API might skip a fallback model. Code built on the SDK's beta tool runner may be on one without having asked, because a thread is that runner's default.